A technical writer runs a Claude Code agent team and wants a check for finished notes applied only to the teammate called `researcher` when it wraps up. She also thought of keying her logs on the team's name.

The `TeammateIdle` hook event runs when a teammate is about to go idle after finishing its turn. It has no matcher support, so her script reads the input to see who is involved. Besides the common input fields, it receives two more:

```json
{
  "hook_event_name": "TeammateIdle",
  "teammate_name": "researcher",
  "team_name": "session-a1b2c3d4"
}
```

`teammate_name` is the name of the teammate about to go idle, and it is the field her script should test. `team_name` is a session-derived team name that is deprecated and will be removed in a future release, so logs built on it would need rework later.